**Making gateway pods run as the `claude-gateway` Google service account**

Claude apps gateway calls Google Cloud's Agent Platform with a Google service account's credentials, and on GKE its pods obtain them through Workload Identity once that is enabled. Three pieces connect the two identities. First comes a Kubernetes identity: `kubectl create namespace claude-gateway`, then `kubectl create serviceaccount gateway -n claude-gateway`. Next, Google IAM must trust it, and finally an annotation names the Google account to use:

```bash
gcloud iam service-accounts add-iam-policy-binding \
  "claude-gateway@${PROJECT_ID}.iam.gserviceaccount.com" \
  --role roles/iam.workloadIdentityUser \
  --member "serviceAccount:${PROJECT_ID}.svc.id.goog[claude-gateway/gateway]"

kubectl annotate serviceaccount gateway -n claude-gateway \
  iam.gke.io/gcp-service-account="claude-gateway@${PROJECT_ID}.iam.gserviceaccount.com"
```

The trust is granted through `roles/iam.workloadIdentityUser`, whose member string holds the namespace and account name as `[claude-gateway/gateway]`.